Getting a silent Claude Code background session running again keeps its conversation, which is saved and resumes after the restart. If you work from the shell, run `claude stop <id>` followed by `claude attach <id>`, since attaching alone reports the cause and exits. If you work in agent view, a second `Enter` on that row tells Claude Code to stop the stuck process and restart the session; the first `Enter` stops nothing. These steps address the error "Session isn't responding". They don't restart shell-command rows, which must be stopped and dispatched again.